**I'm enrolled in the Delulus Productions filmmaking course. Is there anything for Claude that's built around it?**

Yes. Delulus Director is a plugin in the Claude marketplace, listed at claude.com/marketplace/plugins/delulus-director, and its stated audience is students of the Delulus Productions filmmaking course. It gives course guidance in seven areas: story, the Script Draft, characters, directing, performance, editing and video prompts. The listing sums this up as "Course guidance for students of the Delulus Productions filmmaking course: story, Script Draft, characters, directing, performance, editing and video prompts." The same marketplace page carries an "Add to Claude" link for adding the plugin.